The Value tab of Claude Code analytics displays each formula that it uses inline, so the calculations behind estimated productivity lift, cost per commit and estimated annual value are visible. Its inputs are editable as well. Click any input to change it to a value that matches your organization's assumptions, and the tab recalculates its estimates from the new value.